Recording a demonstration for Claude to follow means storing, for every action, what was done, where it happened, and what the screen looked like. In Anthropic's example data model, the action is one of five values:

```python
action: Literal["click", "type", "navigate", "scroll", "select"]
```

It is paired with a human-readable `description` and a `timestamp`. Optional fields hold a `selector` (CSS selector or XPath), `coordinates` (x, y), `url`, a base64-encoded `screenshot`, `viewport_dimensions` (width, height), `speech_transcript` for voice narration, and `value` for type actions. Anthropic's May 13, 2026 guide calls this fundamental unit a "workflow step" and models it as the Python dataclass `WorkflowStep`.